A developer's coding agent fetches repositories all week without trouble, yet the usage figures show its network rule as untouched. He suspects a bug.

In the openshell-policy reference (anthropics/claude-quickstarts), this can be expected behavior. The audit collector counts a connection only if it comes from a binary that the rule lists. That check is stricter than OpenShell's enforcement, which also lets the children of a listed binary use the rule. When a child process such as a `git` helper opens the connection, OpenShell allows it but logs it under the child's path, and the collector drops the line. A rule with no `protocol: rest` that is used only this way therefore shows no use at all. Since `shrink` removes unused grants, the mismatch errs toward less access. The removal arrives as a diff that a person reads and merges.